Before debugging a missing feature in a Python application built on the Claude API, find out which SDK release the process has loaded. The environment may still be using an older Anthropic Python SDK than the one you meant to install. One print statement gives the runtime answer by reading `anthropic.__version__`:

```python
import anthropic

print(anthropic.__version__)
```